**Data path for bundled connectors in Claude Desktop on 3P**

When Claude reads an email or a GitHub issue through a bundled connector in Claude Desktop on third-party (3P) deployments, the content follows two paths. The request to the data provider leaves from the user's own device, where the server is a local process, and Anthropic's infrastructure handles none of the data or tokens. The text that Claude retrieved then joins the conversation, which is sent to the organization's inference provider. This is how every built-in MCP server in the app works.